**Question:** My prompts vary wildly in length, and I want the longest output Claude can give each time. Is sizing the input up front really unavoidable?

**Answer:** It stopped being necessary on September 29, 2025, when the Claude API added a new stop reason:

```
model_context_window_exceeded
```

A stop reason is the value that reports why a response ended. With this one in place, developers could request the maximum possible number of tokens without first calculating how large their input was. For a workload like yours, that removed the per-request arithmetic: ask for the maximum, whatever the prompt's length. If your code branches on stop reasons and was written before that date, add a case for `model_context_window_exceeded`.